**I already chat with Claude most days and I'm fairly comfortable with it. What would I be able to do after AI Fluency for Scientists?**

The Claude Academy course AI Fluency for Scientists (beta) names three abilities that you should have by the end. First, you can get help analyzing sensitive data without sharing the data itself. Second, you can ask for answers that you are able to check, with the code, the assumptions and the sources shown. Third, you can hand off a whole workflow and test whether you can trust the result. For someone who mainly uses chat, the third is a different way of working, because in a chat you direct every step yourself.